**When the task lives outside the browser**

Some tasks involve a native macOS app and can't be completed on a web page. Claude Code's Chrome integration, built on the Claude in Chrome extension, acts in browser tabs, so it doesn't suit that kind of work. The Claude Code feature for controlling native macOS apps in such cases is computer use.